**A cleanup job with no undo**

Hundreds of Slack channels pile up at a construction company, one per building site. A developer writes a cleanup job that removes Claude's setup from any channel quiet for thirty days, reasoning that a paused site can simply be set up again in spring.

That reasoning fails for Claude Tag, which is Claude working as a teammate in Slack. Removing a channel from Claude Tag can't be undone. The removal deletes the channel's sessions and its memory, so a site that resumes work won't get them back.

With the Claude Tag API (beta, available only to Claude Enterprise organizations), the job should remove only channels whose sessions and memory nobody will need again. For a paused site, the developer can change the channel's settings instead of removing it. Each channel has an `enabled` setting for whether Claude is on, and `null` there means the channel inherits the value.